**Connecting the Office add-ins to Microsoft Foundry without an API key**

To let Claude's Office add-ins call a Microsoft Foundry resource without using its API key, an organization gives its users the Cognitive Services User role on that resource. It also needs an Entra app registration of its own, and an admin must consent to the `user_impersonation` delegated permission for Azure Cognitive Services on it. The add-in then authenticates with each person's Microsoft Entra ID token. This credential option is the keyless form of the Foundry direct connection path in Claude for M365.